**Q: Command to hook Linear up to Claude Code?**

Claude Code has built-in MCP support, and the Claude Code ROI guide in the `anthropics/claude-code-monitoring-guide` repository uses it to register the Linear MCP server from the command line:

```bash
claude mcp add linear -s user -- npx -y mcp-remote https://mcp.linear.app/sse
```

This adds a server named `linear`. The part after `--` is the command that the entry runs: `npx -y mcp-remote`, pointed at `https://mcp.linear.app/sse`. The guide sets this up so that Claude can pull in Linear project management data when it generates productivity reports that also draw on Claude Code telemetry.